`--agents` validation in Claude Code runs three checks in order and stops at the first failure:

1. A value beginning with `{`, or the contents of an `--agents` file, that doesn't parse produces one `invalid JSON:` line carrying the JSON parser's own message.
2. An agent definition that parses but doesn't match the schema for CLI-defined subagents produces one line per problem.
3. An agent name starting with `-` produces `<name>: agent names must not start with '-'`.

A value with two kinds of problem shows the second kind only after you fix the first.